A request such as "Run an end-to-end test that verifies the checkout flow works correctly" is written in ordinary language, and so are "Click the Submit button and wait for the confirmation message" and "Navigate to example.com and take a screenshot". All three are suggested prompts on the Claude marketplace page for Microsoft's Playwright plugin. According to that page, the user describes a browser task naturally, and Claude carries it out with the appropriate browser automation tools.